A research assistant product switches models in the middle of a conversation. Long sessions start on Claude Fable 5.1, hard questions get handed up to Claude Fable 5.2, and the follow-ups are handed back down. The developer wants to know whether earlier reasoning survives each handoff.

On Claude Platform, that reasoning travels in thinking blocks, and compatibility here runs in one direction. Claude Fable 5.2 (`claude-fable-5-2`) can read the thinking blocks of earlier models on the Claude API and, where offered, Google Cloud Vertex AI. The upward handoff therefore keeps its reasoning on those platforms.

The downward handoff loses it. No model released before Claude Fable 5.2 reads its thinking blocks, and that includes Claude Fable 5.1. When the newer model's reasoning matters to later turns, the developer should keep the session on `claude-fable-5-2` after escalating.